**Do I authenticate only on the token exchange in Claude Platform OAuth, or does revoking a token need credentials too?**

Revocation needs them too. Claude Platform OAuth (beta) expects client authentication in the body of every `POST` to the pushed authorization request (PAR), token and revocation endpoints. Three parameters carry it:

```
client_id=<your OAuth app's client ID>
client_assertion_type=urn:ietf:params:oauth:client-assertion-type:jwt-bearer
client_assertion=<JWT from your identity provider>
```

Sending an assertion doesn't make `client_id` optional; it is still required.

A confidential client has a second choice, which is a client secret. In that case, `client_secret` goes in the request body and replaces both `client_assertion_type` and `client_assertion`:

```
client_id=<your OAuth app's client ID>
client_secret=<your client secret>
```